Reviewing a junior colleague's pull request, Oskar notices it was adapted from Zoom's example code. It adds an embedded meeting to their real estate app. He wants a short list of what to fix before release.

The zoom-meeting-sdk-web skill, in the partner-built Zoom plugin at anthropics/knowledge-work-plugins, lists React gotchas drawn from Zoom's official samples for the Meeting SDK for Web. Three apply here.

Calling `createClient()` in the component body runs it on every render, so the client should persist in `useRef`. The sample reaches the DOM with `getElementById`, which production code should replace with `useRef<HTMLDivElement>`. Without error state, failures are silent, so the skill says to add `useState` for error handling.

```tsx
const clientRef = useRef<ZoomClient | null>(null);
const containerRef = useRef<HTMLDivElement>(null);
const [error, setError] = useState<string | null>(null);
```

Here `ZoomClient` is `ReturnType<typeof ZoomMtgEmbedded.createClient>`.